**Why a forked skill's `/command` slips past a prompt hook in Claude Code**

You may find that your Claude Code mod drops ordinary prompts yet never sees the `/command` of a certain skill. Check whether that skill sets `context: fork`. For such a forked skill, Claude Code doesn't run `prompt.submit` hooks on the command, so no `drop` can be returned for it. Blocking it takes a different event handler and a different return value: skip the call to `next` and return `{ text: 'the reason' }` from a hook on `command.run`.